A late message from an earlier run of a task can be detected with a plain string comparison in the TypeScript Agent SDK. Run identifiers for the same task order themselves by start time, so one that sorts before the run on screen belongs to a previous run. Do not read any other meaning into the string. When the identifier is missing, as on the `task_notification` with which a resumed session closes a task from the earlier process, fall back to `task_id`. The field being compared is `run_id`, available from v0.3.292.

```typescript
const firstRun = "0mubbs7i8-6f0c2d41";
const shownRun = "0mubc18m1-b7719e05";
console.log(firstRun < shownRun); // true: the message is from an earlier run
```